**I'm defining a shared base type for all Claude Managed Agents stream events. Do the preview events fit it?**

They break the pattern in two places. `event_start` and `event_delta` are the beta preview events that arrive after you opt in with `event_deltas[]`, and they differ from persisted events such as `agent.message`.

First, neither has an `id` or a `processed_at` of its own. The sole identifier they carry is that of the event they preview, found in `event.id` on `event_start` and in `event_id` on `event_delta`.

Second, their type strings don't follow the `{domain}.{action}` convention. Persisted events have names like `session.status_running`, while the two preview types contain no dot. A base type that requires those two fields, or routing that splits the type on a period, needs a separate branch for previews.